`.claude-plugin/marketplace.json` is the file in the anthropics/claude-plugins-official repository that lists plugins for the `claude-plugins-official` marketplace in Claude Code. Its scope is narrowing. The repository's README states that the file is being phased out for third-party plugins and that it will be reduced over time until it covers Anthropic's own plugins. Third-party submissions now go to claude.ai/directory/manage.